Claude Science has different machine requirements for its two user-supplied compute options. To run code on your own computer, you need a Mac, a Linux computer, or a Windows PC. Intel Macs need Claude desktop app version 19.9903 or later, and Windows on Arm PCs need version 19.17116 or later. To run code on a server, lab machine, or cluster, the machine must be a Linux machine, an Apple silicon Mac, or a Windows PC with WSL (Windows Subsystem for Linux).